**We've accepted occasional cache misses from tweaking early prompt content for years. Is the same tradeoff fine now that we return thinking blocks to Claude Sonnet 5.5?**

The stakes are higher. Prompt caching and the prefix check both depend on the earlier content of a request staying the same, but they react differently to a change. With caching, altering early content just means the request misses the cache. Claude Sonnet 5.5 has preserved thinking, so the Claude API also runs a prefix check that compares `system`, `tools`, and the messages preceding each thinking block you send back. Under that check, the same tweak makes the thinking after it invalid, and on Claude Sonnet 5.5 the request may come back as a 400 error. A habit that was tolerable for caching can therefore break a conversation.